A streaming request to the Claude API can return a 200 and still fail partway through. Since the success status went out when the stream began, a later problem, such as one of type `overloaded_error`, travels within the stream itself. No SDK retry follows, so the application's own code has to handle the failure. The message that carries this kind of in-stream failure is called an error event.